"Is there anything between worldwide routing and one fixed region?" asks a developer whose film-subtitle editor calls Claude Opus 4.5 through Claude Models on Google Cloud (Google managed).

A multi-region endpoint is that middle option: it routes dynamically, but within a geographic area. Starting with Claude Sonnet 4.5, Claude Haiku 4.5, and Claude Opus 4.5, the Google-managed platform offers both global endpoints and multi-region endpoints. It also offers regional endpoints, for Claude Sonnet 4.6 and earlier models, so a design built on regional endpoints has to respect that model cutoff.

Price separates the choices as well. Multi-region and regional endpoints both include a 10 percent premium over global endpoints, so subtitle work costing $200 on a global endpoint would cost $220 on either. Google Cloud invoices this platform and publishes the official rates at cloud.google.com/vertex-ai/generative-ai/pricing#claude-models.